When a plant runs Infor M3, the Claude for Manufacturing plugin gets standard and actual operation figures (`SetupTime`, `RunTime`, `UsedLaborSetupTime`, `UsedLaborRunTime`, `ScrappedQuantity` and other fields) from `PMS100MI_LstOperations`. To see which materials a work order carries, it uses `PMS100MI_LstMaterials`. For the production work orders themselves, known in Oracle NetSuite as `workorder`, the plugin relies on two calls, `PMS100MI_SearchMO` and `PMS100MI_Get`.